Mapping where a set of connectors or repositories is attached takes two lookups. Channel and workspace attachments come back from the API as entries of type `slack_channel` or `slack_workspace`. Everything else, such as an attachment to the organization-wide Slack defaults or to a rule covering many channels, must be checked in claude.ai. The API lookup is the target list for a Claude Tag Bundle (a named set of access) in the Claude Tag API, which is in beta and restricted to Claude Enterprise organizations.